Sticky notes with unlabeled identifiers cover the monitor of a developer at a craft brewery, who is setting up a tasting-notes writer to use the brewery's own encryption key. She has lost track of which string goes into which call.

Prefixes sort it out in Claude Platform's Admin API flow for customer-managed encryption keys (CMEK). Creating an external key returns an object whose `id` is the external key ID:

```json
{
  "type": "external_key",
  "id": "ekey_<id>",
  "display_name": "<friendly-name>"
}
```

Workspace IDs begin with `wrkspc_`. The `ekey_` value is needed twice, once to validate and once to attach. The `wrkspc_` value is needed for the attach call. In the Python SDK:

```python
client = anthropic.Anthropic()

validation = client.organization.external_keys.validate("ekey_<id>")

workspace = client.organization.workspaces.update(
    "<workspace-id>", external_key_id="ekey_<id>"
)
```

She should run the second call only after `validation.status` is `success`, because attaching can't be undone.